Imagine two MCP tunnels in Claude Enterprise, where the install for the second was given a connect token created for the first. That install needs its connect token replaced. The misplaced token still shows on the first tunnel's page, and it should stay active if an install there depends on it; otherwise you can revoke it. The tunnel client that holds the wrong tunnel's token logs `invalid credential`.